**Questions and Answers on Claude Skills**

These answers follow Anthropic's "Complete Guide to Building Skills for Claude," in which a skill is a folder of instructions built around a SKILL.md file.

*Does a skill need to be rewritten for each Claude product?*
No. Under the principle the guide calls portability, skills work identically across Claude.ai, Claude Code and the API. One skill runs on all surfaces without modification, provided the environment supports any dependencies that the skill requires.

*Can more than one skill be active at a time?*
Yes. Claude can load multiple skills simultaneously, which the guide calls composability. Authors are advised to make a skill work well alongside others instead of assuming it is the only capability available.

*How do skills relate to MCP, which connects Claude to a service?*
The guide uses a kitchen analogy. MCP provides the professional kitchen, with access to tools, ingredients and equipment, and skills provide the recipes, the step-by-step instructions for creating something valuable. The combination lets users finish complex tasks without working out every step on their own.

*What goes wrong when an MCP integration has no skills?*
By the guide's account, users connect it and then don't know what to do next, and they send support tickets asking "how do I do X with your integration." Each conversation begins from scratch, and differing prompts produce inconsistent results. The connector gets the blame although the real issue is workflow guidance.